**Who can mark an incident resolved?**

Only a human marks anything resolved, whether the incident is still active, has gone stale, or already has a fix in place. People drive the other key moves too: a person declares the incident to make it active and ships the fix that makes it mitigated. A recurrence of the symptom sends a mitigated incident back to active. These four states (active, stale, mitigated, resolved) form the incident state machine of the On-Call Kit, Anthropic's reference implementation for running an on-call with Claude, published at anthropics/oncall-kit on GitHub.